An owner who already prefers an AI chatbot other than Claude can keep using it while learning, because the skills and principles being taught carry over from one AI system to another. The examples shown will feature Claude, the AI assistant from Anthropic, but the choice of model stays with the learner in the Claude Academy course "AI Fluency for small businesses".